During a lunchtime demo of a hiking-trail recommender, a developer wants model details that the audience can read on a projector, and afterwards the same details saved for a small parser. One output style won't serve both.

The `--format` flag of the `ant` CLI, the Claude API's command-line tool, accepts seven values: `auto`, `json`, `jsonl`, `yaml`, `pretty`, `raw` and `explore`. For the projector, `pretty` draws a box around the response for people to read. Its output isn't JSON, so it is the wrong thing to hand a parser. For the saved file, `json` prints indented JSON, as does `auto`.

```bash
# For the audience
ant models retrieve --model-id claude-opus-5-6 --format pretty

# For the parser
ant models retrieve --model-id claude-opus-5-6 --format json > model.json
```